`workflow_run.*` events arrive on the session's stream in Claude Managed Agents (beta) when the session's agent has dynamic workflows turned on. They report on workflow runs, and `workflow_run.status_ended` is the one that says a run ended. The `user.interrupt` event does not end a run. It stops the agent while the agent is running.